**Q: Odd one: Claude for iOS put an event on my calendar with no prompt, but asked permission when I wanted my free slots. Bug? And which other features will ask?**

That behavior is expected. In Claude for iOS, reading the calendar requires permission, but writing calendar events can use the system UI without permission. Finding free time means reading your schedule, so that request triggered the prompt. Location and Maps require permission when Claude needs to access your location, for instance to suggest nearby restaurants; members of Team or Enterprise plans can't access the location tool at this time. Reminders prompts you for permission when Claude needs to access your reminder lists, as it does for "Add milk and eggs to my grocery list."